**System then user, with no assistant between, is rejected**

A 400 error from the Claude Messages API can come from an invisible neighbor: a one-turn reminder that has already cleared but is followed immediately by a `user` message. The reminder renders nothing, yet its position is still validated, and an `assistant` turn must separate it from the next user message. Tool loops hit this when results are sent as several user messages with a reminder among them. Gather the round's `tool_result` blocks into a single user message and add reminders only after it. These placement rules for content-carrying system messages bind turn-scoped system messages (`clear_at: "next_user_message"`, beta `mid-conversation-system-clear-at-2026-08-21`) whether cleared or not.